Sales reps who want to track deals, log activity and see forecasts in a single place, and who do not want to fit their work to a generic template, can use a pipeline their own team has built around the way it really operates. This is the "CRM and pipeline management" use case in the Claude Marketplace listing for Base44, an app-building platform powered by Claude.